**Attach actions in EFS and how long they last**

Attaching is the action that puts a customer's bucket or encryption key to use under Enterprise Frontier Safeguards (EFS) on Claude Platform, and both kinds have lasting effects. An Amazon S3 or Google Cloud Storage bucket is tied to your organization from its first successful attach. A key attach is permanent: Anthropic's record of that key can't be deleted, even after you archive the workspace and delete the user profile. During the beta, talk to your Anthropic account team before you attach a customer's bucket or register their key.